# Recipe: summarizing a long transcript with Claude, quotes first

**Use this when** a request to the Claude API carries a document of more than 20k tokens, such as a full day of conference talks, and the summary must stay faithful to what speakers said. Above that length, the recommended approach is to have Claude copy out word-for-word quotes before it starts the real task. The quotes tie the answer to the text itself and lower the rate of hallucination, which means output that is factually incorrect or inconsistent with the given context.

**Ingredients:** the transcript, an extraction step, a fallback sentence, and a task step limited to the quotes.

```text
<transcript>
{{TRANSCRIPT}}
</transcript>

1. Copy exact quotes in which speakers discuss battery recycling,
   and number them. If you can't find relevant quotes, state
   "No relevant quotes found."

2. Summarize the speakers' positions, referring to the quotes by
   number. Only base your analysis on the extracted quotes.
   Where a position is unclear to you, say "I don't know."
```

**Why each part is there.** The fallback in step 1 gives Claude something definite to write when the transcript never touches the topic. Both that sentence and the restriction in step 2 are borrowed from Anthropic's example of a privacy policy audit for GDPR and CCPA, where Claude first extracts quotes and then analyzes the policy while referencing them by number.

The last line applies another basic strategy: explicit permission to admit uncertainty, which can cut false information drastically.

**Before serving:** the recipe reduces hallucinations significantly without eliminating them, so validate any critical statement yourself.